Lucía teaches probability and is adapting the quickstart dice server for a class demo. She had planned to pull the individual rolls out of the tool's sentence with a regular expression so the display could draw each die.

That parsing is unnecessary. In the MCP App quickstart (an MCP App is interactive UI that an MCP server renders inside a Claude conversation), `roll_dice` returns the numbers as data too. She can see it by POSTing a `tools/call` request to `http://localhost:3000/mcp` with these params:

```json
{"name":"roll_dice","arguments":{"sides":6,"count":4}}
```

The result holds both a `content` text block and a `structuredContent` object:

```text
"content":[{"type":"text","text":"Rolled 4d6: [1, 3, 1, 2] total=7"}],"structuredContent":{"sides":6,"count":4,"rolls":[1,3,1,2],"total":7}
```

The UI draws from `structuredContent`, taking one die per entry in `rolls` and showing `total` in its summary line.